**One destination will receive spans from both `/v1/messages` traffic and agent sessions. Is ZDR eligibility decided per destination?**

It is decided by the feature behind each span. An OpenTelemetry span from Claude Platform has the same zero data retention (ZDR) eligibility as the feature that produced it, so a single destination (the OTLP endpoint configuration that receives your spans) can carry spans that differ in status.

- **Messages API:** `/v1/messages` is the applicable endpoint for ZDR eligibility, and restrictions apply to Covered Models.
- **Claude Managed Agents:** this feature isn't eligible for zero data retention, so its spans aren't either.

After delivery, the service that you chose holds the spans outside Anthropic, under that service's retention and access controls.